Picture a content moderation agent working through a long queue. It begins in a frugal mode and must, at some point, work harder and pick up an extra lookup tool. When should that switch happen?

Both changes break the prompt cache, so they are cheapest together on the first request after the first compaction, the summarizing of a conversation once it passes a token trigger. Anthropic measured this with a triage agent on August 24, 2026, on Claude Sonnet 5 with the 5-minute cache, five sessions per arm. Sessions starting at low effort cost $0.95 USD when the switch to default effort and the added tool came mid-session (requests 12 and 17), and $0.75 USD right after compaction.

A no-change arm at default effort cost $0.81 USD. The $0.75 arm beat it through its low-effort requests and the no-change arm's second compactions, not through caching.